**Q: My script sometimes exits before I see what the agent says about the deploy's outcome. It quits when the session reports idle, which I took to mean "done". What's wrong?**

Idle doesn't always mean done. In Claude Managed Agents (beta, header `managed-agents-2026-04-01`), a `session.status_idle` event carries a stop reason, and you need to read it. At `requires_action`, a tool call still waits on your client, so the turn isn't over and you should keep reading. A stop reason of `end_turn` shows that the turn is over. In a Python event loop:

```python
for event in stream:
    match event.type:
        case "session.status_idle":
            if event.stop_reason.type != "requires_action":
                print(f"Session idle: {event.stop_reason.type}")
                break
```

A normal run ends by printing `Session idle: end_turn`.